**What triggers the extra checkbox in the EFS flow?**

*Terse version please: which orgs, how often?*

Which: organizations that already have access to Enterprise Frontier Safeguards (EFS, beta) and have both a Legacy Zero Data Retention (ZDR) arrangement and a Business Associate Agreement (BAA) with Anthropic. The step applies when the two are combined.

How often: each time you turn on EFS for a workspace. The Claude Console shows a required checkbox about protected health information (PHI), so enabling EFS on three workspaces means meeting it three times.

EFS is not a HIPAA-eligible service and isn't covered under your BAA. Don't send PHI to a workspace that uses EFS.